# Troubleshooting: request handling in older Anthropic TypeScript SDK versions

When a project pins an early release of the Anthropic TypeScript SDK (anthropic-sdk-typescript), a missing behavior is often explained by the version number. Compare the installed version with the release that introduced each feature.

**A 408 Request Timeout is not retried.** Retries on 408 arrived in version 0.6.5 (2023-10-11), which also began handling a `retry-after` value given as a date.

**Retries are not spaced by exponential backoff.** Exponential backoff, in which the wait grows with each attempt, became the retry behavior in version 0.8.0 (2023-10-24).

**No retry count header goes out.** The client started sending one in version 0.28.0 (2024-10-04), and that release also allowed the header to be overridden.

**The client has no default timeout setting.** Version 0.6.1 (2023-08-23) allowed a default timeout to be set for clients, and it exported the `RequestOptions` type. The `X-Stainless-Timeout` header is much newer: the client began sending it in version 0.37.0 (2025-02-24).

**Error messages lack the status code.** Version 0.6.5 added the status code to error messages and exported a root error type. The same release supported importing node or web shims manually.

**The request ID is missing.** For object responses, the `._request_id` property came in version 0.33.0 (2024-12-17). For streams, the `.request_id` getter and `.withResponse()` came in version 0.35.0 (2025-01-21), alongside beta message streaming helpers. A `response` property on streams followed in version 0.36.0 (2025-01-23).

**Installing straight from GitHub is needed.** Version 0.10.0 (2023-11-21) allowed the package to be installed directly from GitHub.